**Is "total input spend times the cache discount" a fair upper bound for prompt caching on the Claude API?**

It overshoots, because only part of the input qualifies. The savings ceiling (the most a cost lever could save) starts from spend on input that is shared across requests and byte-stable, meaning identical bytes every time. That input is the would-be cached prefix. Price those tokens again at the cache-read rate of the model you actually call, and compare the result with what they cost today.

Look the rate up on Anthropic's Pricing page. It is a fraction of the base input price, and the fraction differs by model, so a multiplier copied from one Claude model can be wrong for another.